An insurance-claims triage tool reaches Claude through Microsoft Foundry today, and its team may move to AWS next year. They want to stop re-sending long claim discussions on every call, but they worry that this means a new endpoint, a new response parser or a tie to one cloud.

Message threads fit inside the existing call. A message thread keeps a conversation on the server for a short time so that later requests carry only new messages. The team adds two things to a Messages API request: the `thread` parameter and the beta header `message-threads-2026-08-12`. What comes back is the usual message, so the parsing code stays as it is.

The feature is in beta on four platforms: the Claude API, Claude Platform on AWS, Claude Models on Google Cloud (Anthropic managed) and Microsoft Foundry. That covers both the current deployment and a move to Claude Platform on AWS.